**Reviewer's Checklist for a Draft Statistical Analyses Chapter**

FDA-Clinical-Protocol-Template.md, found in the clinical-trial-protocol skill of Anthropic's anthropics/healthcare repository, suggests a protocol format for NIH-funded Phase 2 and 3 trials under an FDA Investigational New Drug (IND) or Investigational Device Exemption (IDE) application. Its Section 9.4 devotes 9.4.3 to secondary endpoints, 9.4.4 to safety analyses, 9.4.5 to baseline descriptive statistics and 9.4.6 to planned interim analyses. A reviewer can use these questions on three of them.

**Secondary endpoints (9.4.3)**
- Does the draft note, for each endpoint, whether its analysis is dependent on primary endpoint findings?
- Is the measurement defined, with its calculation given where it is not readily apparent?
- Is the scale stated as nominal/binary/categorical, ordinal or interval, and is the endpoint identified as a single/summary measure or a repeated measure?
- Is missing data handling described, with any imputation technique named and justified?
- Are outliers, nonadherence and loss to follow-up addressed?

**Baseline statistics (9.4.5)**
- Is the subsection either completed or noted as not-applicable?
- Are intervention groups compared with descriptive statistics on baseline characteristics, demographics and laboratory measurements among them?
- Does the text indicate whether inferential statistics will be used?

**Safety halting (9.4.6)**
- Are the findings described that would temporarily suspend enrollment and/or study intervention use until a routine or ad hoc safety review is convened? The template's examples are the overall number of serious adverse events (SAEs), occurrences of a particular SAE type, severe adverse events/reactions, and increased frequency of events.
- Does each halting rule say whether it pertains to the entire study, specific arms, participant subgroups or other components?